**Q: I assume the hiring-review skill in Anthropic's claude-for-legal repository ships with a state-by-state list of non-compete and pay-transparency rules?**

It doesn't. The hiring-review skill in the employment-legal plugin neither states nor stores the law. Substantive rules, including covenant enforceability, pay transparency, salary-history limits and exemption criteria, are researched for each hire and cited at the time of the review.

The skill explains its purpose this way: "Offer letters are mostly boilerplate until they're not." It says the jurisdiction check and the restrictive-covenant check are "where this skill earns its keep." What it supplies is a workflow that tells Claude what to look up for the place where the person will work, and every jurisdiction-specific rule comes from that research.